**Q: How often should my app check whether Linked billing customers are still connected?**

Customers can unlink without Anthropic informing you, so pick the moment at which your product learns of it. Linked billing, in the Claude Platform OAuth beta, leaves three options:

- **After a refusal:** when a request is refused, work out the cause of the refusal, and check whether the customer is still linked.
- **Ahead of billing:** check at the point where the customer starts something in your product that bills them.
- **Periodically:** run through every customer on a schedule so that your record of who's linked stays current.

The trade-off is that frequent checks surface an unlink earlier but cost you more requests.